**Q: Our company has a BAA with Anthropic and also Legacy ZDR. Should I just confirm that our current organization has no PHI so that we can get EFS on it?**

No. With both a Business Associate Agreement (BAA) and Legacy Zero Data Retention (ZDR), your company should use Enterprise Frontier Safeguards (EFS, in beta) in a new organization.

Do not confirm that the current organization is free of protected health information (PHI). That applies to both channels: don't make the confirmation in the Verification Portal, Anthropic's site for applying to programs, and don't make it through your account team. The portal serves Claude Platform, Claude Platform on AWS, and Claude Models on Google Cloud (Anthropic managed).